**I want Claude Opus 4.6 to ask before risky operations, but "risky" feels vague. Which examples should I list in the prompt?**

Anthropic's sample prompt for Claude Opus 4.6 groups them into three categories: destructive operations, hard-to-reverse operations, and operations visible to others. The list looks like this:

```text
Examples of actions that warrant confirmation:
- Destructive operations: deleting files or branches, dropping database tables, rm -rf
- Hard to reverse operations: git push --force, git reset --hard, amending published commits
- Operations visible to others: pushing code, commenting on PRs/issues, sending
messages, modifying shared infrastructure
```

Place it after an instruction that tells Claude Opus 4.6 to ask the user before proceeding with such actions, while allowing local, reversible ones like editing files or running tests.